The HTTP verb methods of an Anthropic Go SDK client, including `client.Get` and `client.Post`, send requests to endpoints that have no typed method in the library. They belong to the same client value as `client.Messages.New()`, and they respect the `RequestOptions` set on that client, retries included. In the example below, the header configured in `anthropic.NewClient` also goes out with the request to the undocumented path.

```go
client := anthropic.NewClient(
	option.WithHeader("X-Some-Header", "custom_header_info"),
)

var (
	params map[string]any
	result *http.Response
)
err := client.Post(context.Background(), "/unspecified", params, &result)
if err != nil {
	panic(err.Error())
}
```